**Comparing the two status requests suggested for the monday.com plugin**

The marketplace listing of the monday.com plugin for Claude Cowork says that the plugin brings monday.com work into Cowork conversations for four purposes: managing tasks, surfacing project status, collaborating on docs with live data, and building forms. Two of its example requests concern the second purpose, project status. Like everything else in the plugin, they are phrased in plain, natural language.

The first reads "What's overdue on my sprint board - show a status breakdown and flag any blockers". The second reads "Summarize this week's activity on the Product board and flag anything that's stuck".

| | First request | Second request |
|---|---|---|
| Board | The user's sprint board | The Product board |
| Question asked | What is overdue | What happened this week |
| Output asked for | A status breakdown | A summary of activity |
| What to flag | Any blockers | Anything that is stuck |

The requests differ in their starting point. One begins from missed deadlines and asks how the work divides by status, while the other begins from a span of time and asks for an account of it. Both name a single board, and both end by asking for problems to be flagged.

Boards are only one of the things within the plugin's reach. It manages items, docs and forms as well, and the listing gives its coverage as work management, CRM, dev, service and campaigns.